Claude Code's Chrome integration lets Claude read browser console output to help diagnose problems, and it can filter the messages for specific patterns or error types. Console logs can be verbose, so tell Claude what to look for rather than requesting everything. For example:

```text
Open the dashboard page and check the console for any errors when
the page loads.
```

Claude opens the page and reads the console messages.